**Q: In the Zoom plugin's mobile field diagnostics scenario, metadata tagging is required, correct?**

No, the tagging is optional. The partner-built Zoom plugin for Claude, in Anthropic's knowledge-work-plugins repository, describes "mobile field diagnostics" on the iOS High-Level Scenarios page of its `video-sdk` skill. The scenario has two points. The first is sending real-time camera streams to an expert reviewer. The second reads "Optional metadata tagging on key media events." An iOS app built on the Zoom Video SDK therefore fits this scenario by streaming live camera video to the expert, and it may add tags at key media events or leave them out.